**Q: Which kinds of changes does roadmap-update handle?**

Five operations are defined in the roadmap-update skill, part of Anthropic's Product Management plugin. "Add item" puts a new feature, initiative or work item on the roadmap. "Update status" changes the status of existing items. "Reprioritize" changes the order or priority of items. "Move timeline" shifts the dates for items. "Create new roadmap" builds one from scratch. The skill tells Claude to ask the user which of these they want during the second step of its workflow, after Claude has established the roadmap's current state and before it produces the roadmap summary.